**MCP tool search in the Claude Agent SDK**

MCP tool search is the Claude Agent SDK mechanism that defers the schemas of tools from MCP servers and loads them on demand. Deferral is the default. The saving disappears when tool search is turned off or has fallen back to upfront loading, which happens in some configurations. In that state each MCP server adds every one of its tool schemas to every request, and a few servers with many tools can use significant context before the agent has done any work.